After upgrading the Anthropic Python SDK, a developer's podcast-summarizing service crashes on its first call to the Claude API:

```text
AttributeError: 'Beta' object has no attribute 'prompt_caching'
```

The failing line handled prompt caching, the feature that reuses a repeated prompt prefix to cut cost and processing time. This error typically appears after an SDK upgrade or when code was copied from an outdated example. Prompt caching is available on `client.messages`, without the beta prefix. The old call looks like this:

```python
client.beta.prompt_caching.messages.create(**params)
```

It should be replaced with:

```python
client.messages.create(**params)
```

Here `params` holds the request arguments. Caching in the Messages API is requested through `cache_control`, so those arguments need that field, either at the top level as `cache_control={"type": "ephemeral"}` or on individual content blocks.